**I already signed in to my MCP server through the web Inspector on this laptop. Does my shell script have to log in again?**

No. Pass `--use-stored-auth` to the MCP Inspector CLI on the same machine. It reads the stored auth for the URL given in `--server-url` and injects an `Authorization: Bearer` header.

```bash
mcp-inspector --cli --transport http --server-url https://api.example/mcp \
  --use-stored-auth --method tools/list
```

When a refresh token is stored, the CLI runs the refresh grant first, injects the fresh token, and persists the rotation. That refresh happens on every run. If nothing stored matches the URL, the command exits with code `3` (`no_stored_token`) and lists the server URLs that are stored, which lets you compare them with the one you passed.